# Misconceptions about Claude structured outputs, corrected

Structured outputs let a Claude request supply a JSON schema for the reply. Five beliefs about the feature and its SDK helpers turn out to be wrong.

**"Every Claude SDK cleans up my schema for me."** Most helpers do transform a schema by removing constraints the feature doesn't support. The Java SDK is the exception. It leaves schemas untransformed, and its local schema validation rejects unsupported constraints such as `minimum` or `maxLength`.

**"Once a helper removes `minimum: 100`, the API enforces it anyway."** Claude gets a simplified schema without that constraint. The check against `minimum: 100` runs in your own code, when the helper compares the response with your original schema. That final step exists only in helpers that validate responses.

**"Turning off local validation in Java turns off all schema checks."** The switch affects only the SDK's check and is meant for compatibility issues:

```java
import com.anthropic.core.JsonSchemaLocalValidation;
// ...
.outputConfig(BookList.class, JsonSchemaLocalValidation.NO)
```

The API goes on validating the schema when the request reaches it.

**"Structured outputs keeps nothing at all, with no conditions."** Eligibility for zero data retention (ZDR) is qualified. Prompts and Claude's outputs are not stored, but the JSON schema is cached for as long as 24 hours after its last use, and restrictions apply to Covered Models.

**"Strict tools follow separate retention rules."** Strict tool use, enabled by setting `strict: true` on tools, runs through the same grammar pipeline as structured outputs. The same qualified terms cover it, including the schema cache of up to 24 hours since last use and the restrictions on Covered Models.